With `/claude-api managed-agents-secure`, Claude Code compares the settings of an agent on Claude Managed Agents (beta) against the guide "Secure your Managed Agents deployment". The subcommand is part of the `claude-api` skill bundled with Claude Code, and it changes nothing.

```text
/claude-api managed-agents-secure
```

To choose the agent, add its ID after the subcommand. If you leave the ID out, the skill asks for it.